The Intuit QuickBooks Plugin for Claude has a path for people who are new to QuickBooks. During setup, a newcomer can create their company and connect their bank. According to the plugin's listing on claude.com, Intuit QuickBooks then starts categorizing and analyzing the user's transactions right away.